Tseha, also written Tseha.io, is listed in the Claude marketplace under the tagline "Your coding standards, live in Claude." Its listing calls it "the authoritative source of truth for your organization's development standards" and says those standards are delivered directly to Claude. The stated aim is that the code Claude generates matches how the team actually builds.